Task budgets pace an entire task on the Claude API. A task budget informs Claude of the number of tokens available to an agent loop, and it works as a target, not as a cap. This differs from `max_tokens`, which is a hard limit on thinking and text together and is set separately for each request in the loop.